Anthropic can bill a customer's Claude organization for a product's requests on that customer's behalf after the product's back end obtains a connection ID and OAuth tokens. The connection is the link between the organization and the developer's app. To get these values, the back end sends `auth.claude.com` the one-time code that came back through a browser redirect once the user approved the app. This step is the code exchange in Linked billing, part of Claude Platform OAuth (beta).